**I installed a plugin from a marketplace entry that uses a `command` source in link mode. Under `~/.claude/plugins` I only see links, not the actual files. Did the install break?**

No, that is the expected result. For a plugin installed from a marketplace `command` source in link mode, Claude Code stores links in `~/.claude/plugins` instead of making a copy. The plugin's files stay in the directory that the command prints, so look there for the actual contents.

Check the version if this kind of plugin is going onto another machine: a `command` source requires Claude Code v2.1.229 or later.